When should the loop end? A developer writing a warehouse restocking assistant in Go currently scans Claude's text for words like "done", and the guess is unreliable.

The Claude Messages API reports why a response ended in its stop reason, and the Anthropic Go SDK exposes it as `resp.StopReason`. A manual tool loop compares it with the constant `anthropic.StopReasonToolUse`. A match means the application runs the requested tools and sends another request; otherwise the loop terminates.

```go
if resp.StopReason != anthropic.StopReasonToolUse {
    break
}
```

Tools should run only on a `tool_use` stop, because any other stop can cut a tool call off. One case needs handling before this check: `anthropic.StopReasonPauseTurn` means a server-side tool hit its iteration limit, so the loop re-sends the request to continue, with a cap on the number of resumes.